A `404` while creating a Verification Portal enrollment link doesn't identify its cause by status alone. Start by confirming that the user profile ID you sent is right, since an ID the Claude API can't find produces this status. The other cause with the same code is that your organization doesn't have enrollment link creation enabled. Both come from `POST /v1/user_profiles/{id}/action_urls`.